**One broken tool, with other calls still in progress**

Picture an agent on the Claude Messages API with a test run underway as an async tool call, meaning it was answered as running and its outcome comes later. A fast tool then raises an error. The loop should survive this, and it should equally survive a slow tool that never manages to start. In both situations, the application answers the call with a `failed` result. You can see this handling in the sample Python async tool loop, whereas the "Build an async tool loop" tutorial programs leave it to you for tools that you write.